Debugging a broken data pipeline can keep an analytics team's agent busy for hours. The developer sees that its first request for a second opinion was cheap and its tenth was not, and he goes looking for a caching switch to turn on.

No such switch exists. In Claude Managed Agents (beta), prompt caching on the advisor's side is automatic, and the `advisor` setting holds only `type` and `model`. The advisor is the model that a session's primary thread consults mid-turn.

The rising cost comes from the input. Every consultation sends the advisor the primary thread's conversation so far, so consultations late in a long session use more input tokens. They are billed at the advisor model's rates, not the agent's: a `claude-sonnet-5` agent with a `claude-opus-5-6` advisor pays the Opus 5.6 rates for them. He can name in the system prompt the decisions that merit a consultation. Amazon Bedrock has no advisor models.